`ant messages create` sends a message to Claude from the `ant` CLI, the official command-line tool for the Claude Platform. This call sets a limit of 1024 tokens, passes one user message and targets `claude-opus-5-6`:

```sh
ant messages create \
  --max-tokens 1024 \
  --message '{role: user, content: "Hello, Claude"}' \
  --model claude-opus-5-6
```

`--message` is a structured flag. Structured flags accept relaxed JSON or YAML, which is why the keys `role` and `content` need no quotation marks.